**Does the timeout have to exceed 10 minutes to clear the "streaming is required" error?**

*My context already has a one-hour deadline and the Anthropic Go SDK still refuses my non-streaming call. How big a number does it want?*

Size isn't the problem; placement is. A context timeout of any length leaves `streaming is required for operations that may take longer than 10 minutes` in force. Pass `option.WithRequestTimeout()` directly to the client or the request, and any non-zero value prevents the error:

```go
client := anthropic.NewClient(
	option.WithRequestTimeout(9*time.Minute),
)
```

The value is still a real per-attempt limit, so make it long enough for the response. An idle connection can drop regardless, and the default HTTP client waits at most 10 minutes for response headers unless you supply your own through `option.WithHTTPClient()`.